In a Claude Desktop Code session on a Mac or Linux SSH host, MCP servers defined in `claude_desktop_config.json` run on that host under Claude Code, obey its MCP rules, and end when the session ends. OpenSSH connections already worked this way. Version 5.11492.0, dated 2026-11-12, extended the behavior to sessions on the built-in SSH library, which includes setups where the beta setting `sshTransport` has the value `builtin`.